**What happens after asking about report.pdf**

"What is the contents of the report.pdf document?" is the test question in Claude Academy's example application for Claude with Google Cloud's Vertex AI. Claude is first given the available tools and should pick `read_doc_contents`. The application's Model Context Protocol (MCP) client then runs that tool on the MCP server, the server sends back the document contents, and Claude answers with them. This sequence of sending tools, choosing one, calling it, returning the result and responding is the end-to-end flow of an application that uses an MCP client with Claude.